**Relationship traversal endpoint in the Salesforce REST API**

`GET /sobjects/{type}/{id}/{relationshipName}` traverses a relationship from one Salesforce record. Here `{type}` is the object, `{id}` identifies the record, and `{relationshipName}` names the relationship to follow. The response holds the child records or the parent record, and no query in SOQL, Salesforce's `SELECT`-based query language, is needed. The API reference in the `salesforce-api` skill of Anthropic's claude-tag-plugins repository lists it among the sObject CRUD endpoints.

```
GET /sobjects/{type}/{id}/{relationshipName}
```